A cinema chain's approval form for new Claude procedures has a single checkbox labeled "works." The developer who owns the form wants fields that two reviewers would fill in the same way.

The procedures are Agent Skills, and enterprise guidance sets approval gates on five dimensions, each with one question:

| Dimension | Question |
| --- | --- |
| Triggering accuracy | Does it activate for the right queries and stay inactive for unrelated ones? |
| Isolation behavior | Does it work correctly on its own? |
| Coexistence | Does adding it degrade other Skills? |
| Instruction following | Does Claude follow its instructions accurately? |
| Output quality | Are its results correct and useful? |

These gates are established before any Skill is deployed. The checkbox becomes five fields, and the new showtime-scheduling Skill needs an answer in each.